Claude Cowork runs full tasks across a person's files and tools, and it can be customized at three levels. The first level is context and tools, which covers connectors to work systems and Instructions, the standing rules Claude follows. The second level captures a process in Skills, which are instruction files for repeatable tasks. The third level bundles and shares the setup through plugins, which package skills and connectors together. After this customization is done once, each later task begins with the person's systems connected and the team's process already in place.